**Q: I've quoted jobs for twenty years. Surely proposal-builder can drop the list of past jobs when the price is straightforward?**

Its output template makes no such exception. The proposal-builder skill in Anthropic's Small Business plugin tells Claude, "Always show the comparables," meaning the earlier jobs a price is based on, listed with dates and amounts on a "Based on" line. The template's reasoning is that comparables are the difference between a price the owner can approve in ten seconds and one the owner rebuilds from scratch.

Its made-up example prices five rooftop units from two past jobs: four units for USD 14,200 in Mar 2026 and six units for USD 21,300 in Nov 2025. Both work out to USD 3,550 per unit, so the owner can see that the per-unit number has been steady.